`BetaSystemMessageParam\ClearAt` is the current name of the beta enum formerly called `BetaMessageParam\ClearAt`, in the Claude API PHP SDK for API version `2026-10-21`. The move matches the fields: `clearAt` and `outputConfig` exist on `BetaSystemMessageParam` and on no other message class. `BetaMessageParam::with()` drops both of them when the role is user or assistant, so code that needs either field has to build a `BetaSystemMessageParam`.